**Cap-minus-headroom stripping for user-turn media**

Cap-minus-headroom stripping is the fallback on the Claude API for an application that cannot avoid capping images or documents in user turns while using preserved thinking. When the cap is crossed, the client strips media deterministically down to the cap minus some headroom. This does not make the removal invisible: each crossing is still a history edit under the prefix check, which verifies that the conversation before a replayed `thinking` block is unchanged. Removing earlier media is the edit diagnosed as `media_stripped`.